**Q: I run litigation in-house and have a call with our general counsel tomorrow. Does Claude for Legal have anything for reporting on matters, either one at a time or across the whole book?**

It has both, in the `litigation-legal` plugin of Anthropic's anthropics/claude-for-legal repository. For your call, Matter Briefing (`/litigation-legal:matter-briefing`) produces a deep briefing on a single matter, ready for a general counsel (GC) or outside counsel call. Portfolio Status (`/litigation-legal:portfolio-status`) takes the wider view and reports risk distribution, upcoming deadlines and stale matters. A third agent, Outside Counsel Status (`/litigation-legal:oc-status`), generates weekly status-request drafts across the active portfolio. As with every output from these plugins, what you get is a draft for attorney review and not legal advice.